A biology student asked Claude for a quick data-cleaning script, skipped picking a folder, and let the results pile up wherever the app put them. Weeks later she wants to know whether those files are safe.

They may not be. For a Code session started without choosing a folder, Claude Desktop on third-party (3P) makes a private folder. When `codeSessionRetentionDays` is set and the session has been idle that long, automatic deletion removes the session and also that private folder, with every file in it.

Two things keep the folder. If another session still uses it, the folder stays. In Claude Desktop 19.28495.1 or later, the app also keeps the session and its folder while any file in the folder has changed within the period. For results she needs long term, she should copy them elsewhere, because deleted sessions can't be recovered.